**Gitignored files won't save a worktree from cleanup**

A file that git ignores, such as `.env`, gives a Claude Code subagent or background-session worktree no protection from automatic removal, so copy it elsewhere if you want it. What does protect the worktree is unfinished work that git can see: unpushed commits, modified files or untracked files. While any of those remain, Claude Code's periodic sweep, which deletes worktrees older than the `cleanupPeriodDays` setting, passes the worktree over.